**Which API parameter turns on plugin scanning?**

*Total beginner with Claude Enterprise plugins. I'd like uploads checked, and I figured it's a flag on the request.*

Content scanning is an organization setting in claude.ai, so that is where it gets turned on. Once it is on, newly stored plugin versions are scanned, although claude.ai exempts some, and the Plugins API reports each result in the `content_scan` field. A version that was not scanned shows `content_scan: null`; one reason is that it was stored before scanning was enabled. Write your code to handle `null` even with scanning on.

The feature isn't offered to every organization: those that use customer-managed encryption keys or zero data retention don't get content scanning.